The Compliance API gives an organization's compliance tools access to conversations on the Claude Enterprise plan. It is a second route to conversation content, in addition to the Primary Owner's ability to export all conversations. Claude Academy's nonprofit AI use policy template discloses this to staff in its data-handling paragraph. There, the sentence saying that the Primary Owner can export all conversations carries an added clause for Enterprise organizations: "and our compliance tools can access them through the Compliance API."